# The `matcher` field on a `PreToolUse` hook

In Claude Code, `matcher` is the filter that decides whether a group of hook handlers activates. On the `PreToolUse` event, which fires before a tool call executes, it is compared against the name of the tool being called. The setting below limits the group to Bash tool calls, and it also covers Monitor commands:

```json
"matcher": "Bash"
```

Leaving `matcher` out, or giving it the value `"*"`, removes the filter, so the group activates each time the event occurs.